**Why did `sed` run without a prompt?**

*I was in acceptEdits mode in Claude Code, and Claude ran a `sed` command without asking me first. I expected a permission prompt for a shell command. Is that a bug?*

It matches a deliberate change. Claude Code 1.0.117, released September 19, 2025, added the `sed` command to the auto-allowed commands in acceptEdits mode. Auto-allowed commands are the ones that run without a request for your permission. The condition is the mode: the 1.0.117 change applied to acceptEdits mode, which is the one you were using. A `sed` call going through unprompted there is consistent with what that release introduced.